**Which files does the Agent SDK read by default?**

*Short version: no `settingSources` passed to `query()`. What gets loaded?*

With `settingSources` omitted (the option that controls which filesystem settings are read, `setting_sources` in Python), the Claude Agent SDK loads user, project, and local settings, as the Claude Code CLI does. What it loads includes:

- `~/.claude/settings.json`
- `.claude/settings.json`
- `.claude/settings.local.json`
- CLAUDE.md files
- custom commands

If your repository has a CLAUDE.md file or custom commands, an agent started without the option will load them along with the three settings files.